The gotchas file of the growth-pulse skill, in Anthropic's small-business plugin, warns against burying the funnel drop-off. The funnel is the series of stages a prospect passes through, and the file says the stage that loses the most is usually the highest-value finding available. Fixing it is almost always cheaper than any new campaign. It tends to get buried anyway, because it isn't a headline number.